**Anthropic Console authentication in Claude Code**

Anthropic Console authentication means that Claude Code runs with an Anthropic API key, or with a sign-in to a Console account without one. On this route, all features that require a Claude subscription are unavailable. Every CLI capability that varies by provider is available, with one exception: fast mode with Claude Opus 5 requires provisioned access. Desktop has only partial support, through Claude Desktop on 3P with the Claude API.